**I figured the models in my `fallbacks` list only matter once a refusal happens. So an incompatible third entry is harmless most of the time, right?**

It matters on every request. Server-side fallback (beta header `server-side-fallback-2026-07-01`) checks the request against all the named models before the first model starts. Once each entry's settings have resolved, the request has to be something you could have sent straight to that model.

Schemas are a special case. The API may accept a request whose schema it is unable to enforce on one of the fallback models. Nothing fails up front then, but that model is never attempted, the entries after it aren't either, and the refusal is what you get back. This concerns requests that use structured outputs or strict tool use.